**Q: For meeting summaries in the Zoom Meeting SDK for Windows, `GetMeetingSmartSummaryHelper()` is the current getter, right?**

No, that one is deprecated. According to the AI Companion example in the Zoom plugin (Anthropic's knowledge-work-plugins repository), `IMeetingAICompanionController` exposes three helpers. `IMeetingSmartSummaryHelper`, returned by `GetMeetingSmartSummaryHelper()`, is the legacy smart summary API and is marked deprecated. The current helper for AI-powered meeting summaries is `IMeetingAICompanionSmartSummaryHelper`, returned by `GetMeetingAICompanionSmartSummaryHelper()`. The third, `IMeetingAICompanionQueryHelper`, comes from `GetMeetingAICompanionQueryHelper()` and is the current helper for AI Q&A about meeting content. The two summary names are close, and the current one is the one with `AICompanion` in it.

```cpp
IMeetingAICompanionSmartSummaryHelper* summaryHelper = 
    aiCtrl->GetMeetingAICompanionSmartSummaryHelper();
```

Here `aiCtrl` is the `IMeetingAICompanionController*`.